Reading through an infrastructure pull request, a backend developer named Rafael wonders how the Claude apps gateway knows it is talking to the real database, and whether an unencrypted connection could slip through.

The gateway's AWS Terraform module (`examples/gateway/aws/terraform` in anthropics/claude-code) handles both ends of the link to its store, an RDS for PostgreSQL instance. On the client side, the connection uses `sslmode=verify-full`, checked against the RDS CA bundle baked into the container image. On the server side, `rds.force_ssl=1` enforces TLS.

The bundle is the trust anchor, so Rafael downloads it before building the image when it is absent. AWS rotates the file, and it should not be committed:

```bash
curl -fL --proto '=https' -o ../rds-global-bundle.pem \
  https://truststore.pki.rds.amazonaws.com/global/global-bundle.pem
```